An operations manager at a large company would like her team to make its own internal tools by describing them in plain words. Her director doubts the idea, assuming that such products are meant only for individuals starting a business.

Anthropic's case study on Lovable speaks to that doubt. Lovable turns a plain-language description of an app into production-grade software, and according to the case study it serves three kinds of customer: non-technical founders, teams of all sizes, and large enterprises. The enterprises it names include Microsoft, Uber, HubSpot and Zendesk.

The manager can tell her director that non-technical founders are one part of Lovable's customer base as the case study describes it, and that those four large companies are listed as customers as well.